Tomasz maintains developer tooling for a logistics company. Going through saved credential files on two machines, he finds that one says `oidc_federation` and the other says `user_oauth`, and he wants to know how each got there and whether Claude Code accepts both.

Both files are Anthropic profiles, which are named credential configuration files, and those values are the two auth modes that Claude Code works with.

- `oidc_federation` marks a profile that someone set up for Workload Identity Federation (WIF).
- `user_oauth` marks a profile that came from a person signing in, either by running `ant auth login` or by signing in to a Claude Console account without an API key.

So the first machine was configured for WIF, while on the second a colleague ran `ant auth login` or used the keyless Console sign-in. Claude Code uses profiles of either mode.